**Setup checklist: what the first request needs if users must see Claude's interim reports**

With async tools on the Claude API, Claude can summarize one finished call and then call the `wait` tool for another. That summary is text written before a tool call, and such text doesn't always arrive as a `text` block. Some models can return it as a `thinking` block, and on those models the block is empty at the default `thinking.display`. An interface that needs these reports should prepare before the conversation starts.

- [ ] **Define a send-to-user tool.** This is a tool through which Claude passes a message to the user. The Prompting Claude Fable 5 guide has a sample that isn't specific to that model. The prompting guides for Claude Opus 5.5 and Claude Sonnet 5.5 cover the topic under user-facing progress updates.
- [ ] **Declare it in `tools` on the first request.** The wait tool follows the same rule.
- [ ] **Explain it in the system prompt.** Claude should use the tool for reports on calls and reply in ordinary text when no call is running.
- [ ] **Answer wait calls with the recommended text.** That includes early endings: when a call is closed with a `failed` result while a wait call is held, the wait call is answered in the same message with `A result arrived.` Any other unanswered `tool_use` block in the last response is answered there as well.
- [ ] **Plan for misses.** The tool and the recommended wait-answer text raise the odds of receiving Claude's reply or report without guaranteeing it. Claude can still write text and then call `wait`. On Claude Fable 5, the recommended text has less effect than on the other models.